**We're swamped this quarter. How much time does it take to learn a whole new platform like Claude Code?**

Claude Code isn't a platform you have to learn. It is a tab in the Claude app, which you may already use, or a terminal command. With Claude Desktop there is nothing to install: sign in and open the "Code" tab. The terminal install takes about two minutes. Either way, try it on one real bug. The Claude Code champion kit also sets a low bar for walking away: if Claude Code does not return value within your first session, setting it aside is reasonable.